A user types "Also sort it by date" while a report tool is still working, and the report then finishes. The application wants to send both items to the Claude Messages API. The tool's late result (its `tool_result` after the earlier running one) goes first, and the user's words or an image go after:

```json
{
  "role": "user",
  "content": [
    {"type": "tool_result", "tool_use_id": "toolu_report_1", "status": "completed", "content": "Report has 58 rows."},
    {"type": "text", "text": "Also sort it by date"}
  ]
}
```

Sent as a separate `user` message just ahead, the sentence gets merged in front and causes `` `tool_result` blocks must come before other content ``.